**Our infra team says sandbox egress rules will handle the agent's browsing, since everything executes in the sandbox. True for Claude Managed Agents?**

Not for the two built-in web tools. Anthropic's servers execute `web_search` and `web_fetch`, and the sandbox does not. As a result, a self-hosted environment puts no limit on the sites those tools reach, and neither does `unrestricted` networking.

One environment setting does carry over: when a cloud environment uses `limited` networking, its `allowed_hosts` list is applied to both tools. In any other setup, restrict the tools on the agent itself, with `allowed_domains` or `blocked_domains` on the `web_search` and `web_fetch` entries of the agent toolset. Your organization's web search and web fetch settings on the Claude Console's Capabilities page apply as well.